How many tokens a picture costs on the Claude API depends on its resolution. A developer who plans to send screenshots or photos to Claude has two further checks to make: whether the file's format is among those supported, and whether the file falls within the size limits. All three questions belong to the image input feature of Claude Platform, which is called Vision. Its reference, including sample code, is `https://platform.claude.com/docs/en/build-with-claude/vision.md`.